Somebody rearranged the factory-floor dashboard in Grafana overnight, and the plant's data analyst wants yesterday's layout back.

The grafana-api skill reference in Anthropic's claude-tag-plugins repository lists three Grafana HTTP API endpoints for this. `GET /api/dashboards/uid/{uid}/versions` returns the version history and takes the params `limit` and `start`. `GET /api/dashboards/uid/{uid}/versions/{ver}` returns one version's full JSON, which lets him inspect a candidate before committing to it. The restore call takes the chosen version number as `N`:

```
POST /api/dashboards/uid/{uid}/restore

{"version": N}
```

If he checks Grafana's public Dashboard Versions docs page, he won't find the restore endpoint there. The reference notes that it is not on that page but is present in Grafana source. Because the restore call sends a body, it needs `Content-Type: application/json`.